A site reliability engineer named Hana is tidying up after a finished project. She wants to see which tunnels exist, look closely at one, and retire it.

The Claude Tunnels API has an endpoint for each step. List Tunnels returns the collection:

```http
GET /v1/tunnels
anthropic-beta: mcp-tunnels-2026-06-22
```

Get Tunnel reads a single tunnel, with its ID in place of `{tunnel_id}`:

```http
GET /v1/tunnels/{tunnel_id}
anthropic-beta: mcp-tunnels-2026-06-22
```

Archive Tunnel is a POST to the tunnel's `archive` path:

```http
POST /v1/tunnels/{tunnel_id}/archive
anthropic-beta: mcp-tunnels-2026-06-22
```

All three calls require the `anthropic-beta: mcp-tunnels-2026-06-22` header. The Tunnels API is in research preview and may change without a deprecation period, so Hana records that warning in her cleanup runbook next to the two GET requests and the one POST request.